To stop slow Claude calls, the developer of a spreadsheet formula helper runs each one in a background thread with a stopwatch and abandons it when time is up. The thread code is fragile, and the abandoned calls keep waiting.

The Anthropic Python SDK has a `timeout` option for this job. It takes either a float in seconds or an `httpx2.Timeout` object, and it replaces the 10-minute default for non-streaming requests.

```python
import httpx2
from anthropic import Anthropic

# A 20-second default for all requests
client = Anthropic(timeout=20.0)

# Or more granular control
client = Anthropic(
    timeout=httpx2.Timeout(60.0, read=5.0, write=10.0, connect=2.0),
)

# An override for one request
client.with_options(timeout=5.0).messages.create(
    max_tokens=1024,
    messages=[{"role": "user", "content": "Explain this formula: =SUM(A1:A9)"}],
    model="claude-opus-5-6",
)
```

The object form needs `import httpx2` and sets `read`, `write` and `connect` values separately. A timeout raises `APITimeoutError`, and timed-out requests are retried twice by default.